A warehouse supervisor on a Claude Team plan has made a stock tracker that stores shared data. Shift leads should update the counts without redesigning it, the finance lead should leave remarks, and his deputy should be able to rework it.

Claude artifacts have an access level for each need, chosen per person in the "Share" menu:

- **Contributor** suits the shift leads. It lets people change the artifact's data but not the artifact itself. It exists only on Team and Enterprise plans, and only for artifacts that store shared data.
- **Commenter** suits finance. It includes everything in Viewer (such as opening the artifact and reading comments), plus adding comments and downloading any files the artifact offers.
- **Editor** suits the deputy. It includes everything in Commenter, plus making changes.